**Q: How do I see how many of a subagent's output tokens were thinking? TypeScript Agent SDK, and reading the field directly sometimes throws.**

The value is `usage.output_tokens_details.thinking_tokens` on a completed `AgentOutput`, the result of the `Agent` tool. It counts the output tokens of the subagent's final API request that were thinking tokens, so it doesn't cover the whole run. Direct access can fail because every level is optional; guard both the object and the field:

```typescript
import type { AgentOutput } from "@anthropic-ai/claude-agent-sdk/sdk-tools";

function thinkingTokens(result: AgentOutput): number {
  if (result.status !== "completed") return 0;
  const { usage } = result;
  return usage.output_tokens_details?.thinking_tokens ?? 0;
}
```

`output_tokens_details` requires TypeScript SDK v0.3.228 or later, which bundles Claude Code v2.1.228.